The `betas:` argument of the Anthropic Ruby SDK takes an array of strings, each the name of a Claude API beta. It is valid only on methods under `client.beta`. The non-beta path, for example `client.messages.create`, is not a valid place for it. The request below enables the task budgets beta for Claude Opus 5.6.

```ruby
response = client.beta.messages.create(
  model: :"claude-opus-5-6",
  max_tokens: 16000,
  output_config: { task_budget: { type: :tokens, total: 64_000 } },
  tools: tools,
  messages: messages,
  betas: ["task-budgets-2026-03-13"]
)
```